Persistent kernels are a design choice in Claude Science, Anthropic's research app: an agent loads a dataset once into a persistent Python or R kernel and then explores it without re-loading. Variables, dataframes, and loaded models stay in memory across the whole analysis. Agents also see their own plots, because every generated figure is fed back into the agent's context. That lets an agent run QC on its own output, for example spotting an outlier cluster in its own UMAP and filtering it before moving on.